**Routing model calls through a cloud provider or your own gateway**

Teams that want their agents' model calls to go through their own model gateway, or to a cloud provider, can arrange that by running Claude Managed Agents on a self-hosted server. Sending the calls to the Claude API is also possible there. This optional capability, exclusive to self-hosting, is the choice of inference provider.